`ant apply`, a command of the Anthropic CLI (`ant`), gained Amazon Bedrock support in version 2.15.0, released 2026-12-01. With `--bedrock-region` in use, it created, updated and archived agents and memory stores on Amazon Bedrock, reading the same files as it did elsewhere. Its limit was four kinds of resource: it stopped at a skill, an environment, a vault or a deployment, since Amazon Bedrock didn't have those.